**Q: If compaction is about to shrink my context anyway, should I bundle my effort switch and new tool into the request that sets it off?**

Wait one more request. Compaction summarizes the conversation once the prompt passes a token trigger, and the cheap moment in Anthropic's triage-agent test on Claude Sonnet 5 (5-minute cache) was the first request after it.

In the August 24, 2026 runs, an effort switch and an added tool made there kept cache reads at 91% of prompt tokens, with cache re-write costs within $0.01 USD of sessions that changed nothing. Making both changes on the triggering request, tested August 25, lowered reads to 86%. That request's summarization pass wrote the 81,000-token context to the cache instead of reading it, costing $0.21 USD against $0.04 USD.